# What a Hookify Rule Is

Hookify is a plugin in Anthropic's claude-plugins-official GitHub repository. It includes a skill named writing-hookify-rules (version 0.1.0), which documents how rules are written. According to its description, the skill should be used when a user asks to "create a hookify rule", "write a hook rule", "configure hookify" or "add a hookify rule", and also when someone needs guidance on rule syntax and patterns.

A hookify rule is a markdown file that begins with YAML frontmatter, the block of key-value settings between two `---` lines. The frontmatter defines a pattern to watch for, and the markdown below it holds the message to show when that pattern matches. Each rule is stored as `.claude/hookify.{rule-name}.local.md`.

The basic layout looks like this:

```markdown
---
name: rule-identifier
enabled: true
event: bash|file|stop|prompt|all
pattern: regex-pattern-here
---

Message to show Claude when this rule triggers.
Can include markdown formatting, warnings, suggestions, etc.
```

On the `event` line, the five names are alternatives, and a real rule picks one of them. Three fields are required: `name`, `enabled` and `event`. A further field, `action`, is optional.

Everything after the closing `---` is the message body, and its reader is Claude, which sees the text when the rule triggers. The skill lists four traits of a good message. It explains what was detected, explains why that is problematic, suggests alternatives or best practices, and uses formatting such as bold text and lists for clarity.